# How to save Claude Science app content that the move to Claude skips

Adding work from the standalone Claude Science app to Claude leaves some content where it is. Access to the app ended on December 16, 2026 (January 8, 2027 for Enterprise), so steps 2 to 4 work only if you still have app access.

1. **Know what stays behind.** The move skips older versions of files, files that look like credentials, hidden files, bookmarks, side chats, unsent comments, other tools' results, helper agents' replies and earlier versions of edited messages. Most code that Claude ran does come over, as separate project files with what it printed, though it doesn't show in chats. With HIPAA compliance enabled, the printed output stays behind unless something that comes over repeats it.
2. **Unhide the files you want.** Open the project's **Files**, select **Artifacts > Hidden**, and choose **Unhide** from each file's menu. Quit the app, then add your work again.
3. **Export your Notebook code.** Code you typed in a chat's **Notebook**, and its output, doesn't transfer, apart from code in the record of how a saved file was made. Open the chat's menu, choose **View notebook**, and select **.ipynb**. The result is a zip file whose notebooks have no plots. Repeat this for every chat.
4. **Copy text by hand.** Bookmarks, side chats and unsent comments are kept by copying the text you want.
5. **Check file sizes.** Files over 250 MB don't come over. The limit drops to 30 MB for most images, for some other files, and on the Free plan. Some skipped files can be attached to a chat separately. If a file within the limits was skipped for its size, add your work again.